**Q: Our support team starts every case in text chat. Does the Zoom plugin's iOS Video SDK material assume customers leave our app when they need video help?**

It assumes the opposite. The scenario called "iOS-first support escalation," in the `video-sdk` skill of the partner-built Zoom plugin for Claude (Anthropic's knowledge-work-plugins repository), describes a transition from text support to live video inside the app. Its second point is to "Persist case context while session state changes," so the details of the support case are kept as the session moves from one state to another. This is the fourth of five use cases on the plugin's iOS High-Level Scenarios page.